In Claude Academy's literature review example on the gut-brain axis and mood disorders, Claude searched PubMed and curated 42 papers: 12 systematic reviews, 18 RCTs (randomized controlled trials) and 12 mechanistic studies. It arranged them into a three-phase reading plan. Phase 1, Foundation Papers (Week 1), held high-impact systematic reviews and meta-analyses. Phase 2, Mechanism & Evidence (Weeks 2-3), held mechanistic studies and the strongest clinical trials. Phase 3, Gap Analysis (Week 4), covered emerging research and contradictory findings.